# Four Zoom GraphQL Operations Compared

The GraphQL reference in the Zoom plugin, a partner-built plugin in Anthropic's knowledge-work-plugins repository, gives sample operations for the beta Zoom GraphQL API. It describes the API's schema as mandatory and strongly typed, and the samples declare a type for each variable.

| Goal | Field called | Position | Variable types |
|---|---|---|---|
| List a user's meetings | `meetings(first: 50)` | Inside `user(id: $userId)` | `ID!` |
| Read one meeting | `meeting(id: $meetingId)` | Top level | `ID!` |
| List a user's recordings | `recordings(from: $from, to: $to, first: 50)` | Inside `user(id: $userId)` | `ID!`, `DateTime!` |
| Create a user | `createUser(input: $input)` | Top level of a mutation | `UserCreateInput!` |

The two lists are both nested under a user, but only the recordings list takes a date range. Meeting nodes carry fields such as `topic`, `startTime`, `duration`, `timezone` and `joinUrl`. Recording nodes include `totalSize` and a `recordingFiles` list with `id`, `fileType`, `fileSize` and `downloadUrl`.

The single-meeting query needs no user ID. One request returns the meeting's details, the host and the participants, as this shortened version shows:

```graphql
query GetMeetingDetails($meetingId: ID!) {
  meeting(id: $meetingId) {
    id
    topic
    host {
      id
      email
    }
    participants {
      edges {
        node {
          name
          email
          joinTime
          leaveTime
        }
      }
    }
  }
}
```

The mutation differs in taking an input object. The sample sets `action` to `"CUST_CREATE"` and fills `userInfo` with `email`, `firstName`, `lastName` and a `type` of `"BASIC"`. Its counterpart for edits, `updateUser(id: $userId, input: $input)`, expects `UserUpdateInput!`.